Two developers at the same company compare screens. One hosts her code on GitLab, and the Code tab in Claude Desktop has stopped showing how her merge request is doing. The other uses GitHub and notices no difference.

Their administrator runs a third-party (3P) deployment with `disableNonessentialServices` set. Claude Desktop v4.23118.0 (2026-11-05) changed that setting so that it also stops the Code tab from reading the status of GitLab merge requests and Gerrit changes. GitHub is not affected, which explains the second developer's screen. Nothing is wrong with the first developer's repository: while the setting applies, the Code tab doesn't read the status, and a teammate who reviews changes in Gerrit would find the same.